Key order is easy to lose, because some databases and JSON libraries do not write an object's keys back in the sequence they received them. That matters when continuing a stopped Claude turn. If the tool definitions (`tools`) or the output configuration (`output_config`) reach the Claude API with their keys in a new order, the resuming request may fail with `resumption_request_changed`. Preserving that order is a rule of Resumable Messages, which is in beta.